Three requests reach a deal team's analyst on the same afternoon. One banker sends an empty template with a spreadsheet, another wants a figure changed on slides that are already filled in, and a third complains that a finished slide looks wrong. The pitch-deck skill in Anthropic's anthropics/financial-services repository opens its workflow with a decision tree that sorts work like this into three types, each with its own route.

Populating an empty template with source data follows the skill's Template Population Workflow. Editing existing populated slides means that Claude extracts the current content, modifies it and revalidates. Fixing formatting issues on existing slides means consulting the skill's "Common Failures" table and applying targeted fixes. The first banker's request therefore gets the Template Population Workflow, the second gets an extract, modify and revalidate pass, and the third gets targeted fixes.